**Q: Forked subagents in Claude Code: are they internal only, or can I turn them on?**

They became available on external builds in Claude Code 2.1.117, released on April 22, 2026. That release made it possible to enable forked subagents on external builds by setting `CLAUDE_CODE_FORK_SUBAGENT=1`. In 2.1.117 the feature was something you switched on yourself with that variable.

Check your installed version first, then start Claude Code with the variable set:

```bash
claude --version
CLAUDE_CODE_FORK_SUBAGENT=1 claude
```

The value that the release notes gave for the variable is `1`.